A support agent at an electronics store reports a bug. When he moves between two customer chats, the note he typed for one customer shows up in the other. The developer finds a single variable holding the current conversation.

The context-switching contract in the partner-built Zoom plugin for Claude, found in Anthropic's knowledge-work-plugins repository, covers this case for Zoom Contact Center integrations. It treats `engagementId`, the identifier of an engagement, as the primary state key. It says never to assume a single engagement in memory for messaging channels. It also calls for restoring state on each engagement context change.

The single variable makes exactly the assumption the contract rules out. The fix is to store each draft under its own `engagementId`. Whenever the engagement context changes, the code looks up the newly active `engagementId` and restores the state saved for it.